Elena set a memory ceiling for Claude's commands inside a Linux container, then watched a data-processing job sail past it.

Claude Code enforces `CLAUDE_CODE_TOOL_MEMORY_LIMIT` (Linux and WSL, v2.1.233 or later) with a memory cgroup. If it can't set that cgroup up, commands simply run uncapped. To learn the reason, Elena should read the debug log:

```bash
claude --debug
```

Fixing the cause mid-session won't take effect by itself. The first process Claude Code starts settles the outcome: the cap is on, or it is off because of an off value or a failed cgroup setup. Claude Code keeps that result until relaunch. After she repairs the setup, or whenever she changes or removes the value, she has to launch `claude` again for it to apply.